# Two engineers on a plugin promotion gate

*Priya and Tomás maintain a CI job that publishes a pinned plugin through the Plugins API, a Claude Enterprise-only interface. Pinned means that uploads are stored but not served to members until promoted.*

**Tomás:** Walk me through what happens on a new tag.

**Priya:** I record the plugin's `latest_version_id`, upload with `POST /v1/organizations/plugins/{plugin_id}/versions`, and read the new version's `content_scan`. Then this gate decides.

```python
def can_promote(content_scan):
    if content_scan is None:
        return True
    return (content_scan["status"] == "completed"
            and content_scan["assessment"] in ("pass", "warn"))
```

**Tomás:** Why does `None` pass?

**Priya:** A `null` scan means the version was not scanned, so there is nothing to check. For anything the gate rejects, I keep the version's ID and skip promotion for that run.

**Tomás:** Can a failed build ever get through later?

**Priya:** Yes. An organization owner, or a member whose custom role can manage **Libraries**, can allow the failed version in claude.ai. The API can then report `completed` with `warn` and the failed scan's `reason`. As long as it reads that way, I can make it the served version and members can receive it.

**Tomás:** And if the version stops being allowed?

**Priya:** The API reports whatever the newest completed scan concluded. If that is `fail` or `unknown` and the version is being served, members are cut off from the plugin.

**Tomás:** So a run that rejects its build just exits?

**Priya:** No. It still sends `POST /v1/organizations/plugins/{plugin_id}` with the version I want served. I take that ID from my own records, because the plugin's `served_version_id` might name a version saved in claude.ai.